Priya leads a small backend team and is tired of hearing three different complaints. One developer says the coding assistant asks for approval too often, another wants every new session to start in the same mode, and a third says the automatic safety check keeps stopping harmless commands. She assumes these are three unrelated problems with three separate fixes.

In Claude Code they all fall under one group of keys, the permission settings, which live in its settings files. The permission settings decide three things: what Claude can do without asking, which permission mode new sessions start in by default, and what auto mode's classifier allows. The classifier is the check that blocks or allows actions while auto mode is on. Keys in this group include `permissions`, `autoMode` and the managed-only `allowManagedPermissionRulesOnly`.